**How to limit a Claude connector to one team and a chosen set of tools (Enterprise plans)**

On Claude Enterprise plans, custom roles cover connectors. An admin makes two decisions for each custom role: which connectors are available to it, and which individual tools on those connectors the role's members can use. A connector such as Asana has its own tools, and a role can be allowed some of them while others are blocked.

1. Open Organization settings > Roles, where Enterprise admins set connector and tool access for each custom role.
2. Go to the custom role held by the team that needs the connector, and open its Connectors tab.
3. Choose which connectors are available to that role.
4. Set the tools on each available connector to allowed or blocked. The image in Anthropic's changelog shows a Connectors tab in which Asana tools are set this way.

These choices are made role by role, so an admin who manages several custom roles decides connector and tool access for each one.

Anthropic describes the purpose in its Claude changelog entry "Control connector access with custom roles," which is aimed at IT and admins on Enterprise accounts. The entry says: "You can now roll out a connector to the team that needs it, and limit it to the tools you're comfortable with." The first half of that sentence corresponds to choosing connectors for a role, and the second half corresponds to allowing or blocking individual tools.